When a user wants a different microphone or a different speaker, an app built on the Zoom Video SDK for Web makes a separate call for each device. A microphone change passes the microphone's ID to `stream.switchMicrophone`, and a speaker change passes the speaker's ID to `stream.switchSpeaker`. Each call is awaited, and the media stream must be retrieved after the session join has finished.

```javascript
const stream = client.getMediaStream();
await stream.switchSpeaker(speakerId);
await stream.switchMicrophone(micId);
```